**`"budget": null` and what it forecloses on a session**

`"budget": null` in a session update deletes the spend cap of a Claude Managed Agents (beta) session, and the deletion cannot be undone. After it is accepted, that session can never be given another budget. When the goal is more room under a ceiling, the update should carry a new `max_list_cost` instead, with the amount written as a string of US cents. Deployments behave differently: a deployment's budget can be cleared with `"budget": null` and set again later, but an individual session's budget cannot.